**Our network blocks outbound traffic by default. I allowed the identity provider's host for our self-hosted Claude Managed Agents server, so single sign-on should have what it needs, right?**

Possibly not, because two hosts are involved. For each entry of `auth.issuers`, the list of OpenID Connect issuers it accepts tokens from, a self-hosted Claude Managed Agents server fetches signing keys from the host in `issuer_url` and also from the `jwks_uri` host named in the issuer's discovery document. Look up that `jwks_uri` value and admit both hosts in your outbound rules.

While you are there, check the value of `issuer_url` itself. The field is required, and it has to be written exactly as it appears in the `iss` claim of the issuer's tokens, so copy it from a real token's claim.